**Two fixes for `the certificate is signed by an authority this host does not trust`**

`the certificate is signed by an authority this host does not trust` tells the operator of a self-hosted Claude Managed Agents server that the mail server's certificate comes from a certificate authority the server doesn't trust. One fix is to use a certificate from an authority that your server trusts. The other is to set your server up to trust your own certificate authority. Either way, a restart of the server comes last.